# How to use Claude Code with a screen reader over SSH

Screen reader mode makes Claude Code print plain, linear text that VoiceOver or NVDA can read in order. When you connect to another machine over SSH and run Claude Code there, the configuration belongs on that remote machine, because that is where Claude Code runs.

1. **Connect to the remote host** with SSH as you normally do.

2. **Set the environment variable in the remote shell.** For Bash or Zsh:

   ```bash
   export CLAUDE_AX_SCREEN_READER=1
   ```

   If the remote shell is PowerShell:

   ```powershell
   $env:CLAUDE_AX_SCREEN_READER = "1"
   ```

   This covers sessions started from that shell.

3. **Make it persist.** Add the same line to the shell profile on the remote machine so that future shells have it. Alternatively, put `"axScreenReader": true` in the user settings file on the remote machine.

4. **Start Claude Code** and listen for `[Screen Reader Mode: on via env]`, or `[Screen Reader Mode: on via settings]` if you relied on the setting.

5. **Adjust the startup pause if you want to.** After the confirmation line, Claude Code waits 3 seconds before drawing the first prompt so your screen reader can finish, and any key ends the wait. The `CLAUDE_AX_STARTUP_QUIET_MS` environment variable changes the length of that wait and needs Claude Code v2.1.217 or later.

If you hear `Screen reader mode is off: project settings can't turn it on`, only the project has asked for the mode. Set the variable to `1` in the remote shell, launch with `--ax-screen-reader`, or add the key to the remote user settings file and restart Claude Code.